Because a newly raised goal has to be settled by sending out a wave of worker queries, concluding in the same step is forbidden. The math-proof plugin's `/math-proof:siege` skill therefore makes the two actions exclusive: after the ledger's [GOAL] claim is established, the judge picks one of them. Choosing the raise means that no DONE file gets written in that step. The judge is also allowed to make the raise before the audits, the verify queries that certify the proved goal, have come back.